**Q: I'm browsing the StockPilot workshop code and found a skill folder called `forecasting`. What's it for, and when does the agent load it?**

That skill belongs to StockPilot, the inventory-management agent for an outdoor-gear retailer in Workshop W5 of Code with Claude 2026. It lives in the anthropics/cwc-workshops repository at `agent-decomposition/.claude/skills/forecasting/SKILL.md`. It covers two things: how to produce a demand forecast for a SKU (a single stocked product), and when to hand that job to a subagent versus computing it directly. Its description gives the loading triggers as any task involving "forecast", "how much will we sell", "next month", promos, or seasonal SKUs. The workshop materials are marked as not maintained.